`disableDesktopLocalSessions`, the managed key that turns off on-device Code sessions in the Claude desktop app, can have a side effect at deployment. If you add a device's first admin source in order to deliver the key, Claude Code can stop applying the policy that Claude Desktop supplies, such as its egress allowlist. To keep that policy, let the embedding host add policy.